**I've been running Claude Code in my terminal for a while. Can I move a session into the desktop app, and what do I get there?**

You can. Claude Code runs directly in the Claude desktop app, and one command brings a CLI conversation across:

```
/desktop
```

Inside the app you can preview running servers, review local code changes, and monitor pull request status, all without leaving it. The desktop app is not the only place to pick up your work, since you can also continue from the web or from your phone. Claude Code is available on the Pro, Max, Ultra, Team, and Enterprise plans.